**Design note: a multi-user assistant on Anthropic Go SDK message threads**

*Storage of the conversation.* The assistant uses message threads, a beta feature of anthropic-sdk-go. The server keeps each conversation, so a request holds the new messages only and not the full history.

*Isolation between users.* Every user gets a separate thread and separately built values. Slices, maps and pointers passed to a thread are not copied, which means a later edit to one of them can show up in later requests, including resumes that the thread performs automatically. Within one user's session, the thread's `MCPServers` slice is shared with whatever `Fork` and `NewToolRunner` produce, so code that edits that slice has to account for all of them.

*Where credentials live.* The assistant runs tools through `thread.NewToolRunner` and may resume stopped turns by hand. Either condition calls for the same placement: credentials and MCP servers are set on the thread when it is created, not on individual calls.

*Tools the user can decline.* One tool sends a calendar invitation, and the user may decline it, at which point the code leaves the runner with `break`. A `break` does not stop the call from running later. A tool runner that resumes the turn runs the turn's earlier tool calls as well, even those a previous runner stopped at with `break`, and they are absent from the message it returns. For turns that contain such a call, the assistant finishes the turn with `Send` and answers the calls in `thread.Messages()` itself, which lets it choose the ones that run.